**Added a custom tool, and now the session just sits there**

*On our self-hosted Claude Managed Agents server, I gave my agent a custom tool. The session goes idle with `stop_reason.type` set to `requires_action`. Will it continue if I wait?*

Waiting won't help in this case. A `stop_reason.type` of `requires_action` on a `session.status_idle` event means that the session has paused for a tool call. When that call is a custom tool call, or a request to confirm a tool call, only your code can answer it. An agent that uses either one needs client code that answers these pauses.

The same stop reason has one other cause: a call to a worker-run tool, such as `bash`, that no worker took for about 3 minutes. That pause ends when a worker returns the result, with nothing for your code to answer.